`sso_provisioning_mode`, `ip_allowlist_enabled`, and `code_execution_network_egress_enabled` show how the effective organization settings endpoint of Anthropic's Compliance API reports what is enforced instead of what was last stored:

* `sso_provisioning_mode` gives a configured SCIM (System for Cross-domain Identity Management) mode only while directory sync is enabled.
* `ip_allowlist_enabled` is `true` only while the allowlist is on and at least one range is active.
* `code_execution_network_egress_enabled` is `false` whenever code execution is off.